A solo developer building a gym's membership assistant looks at two small specialist agents, each little more than a lookup. She can already tell that once they are joined, she will move the result into the main agent anyway, and two rounds of testing seem wasteful.

Anthropic's single-agent-loop-kit allows a shortcut here. Its step 2 merges two subagents, and its step 3 folds a subagent into the main agent, turning it into a skill and tools there. If both subagents are thin and the merged agent would obviously be folded next, the pair can be folded straight into the main agent with step 3 instead of merging first. Both conditions must hold. The direct fold still counts as one change with one eval run, so she measures it once.